The log of message IDs and user profile IDs is a record that a platform offering Enterprise Frontier Safeguards (EFS) keeps for its customers' Claude API traffic. Whenever a response comes back with a `msg_...` message ID, the platform writes that ID down together with the user profile ID that the request carried in `anthropic-user-profile-id`. These pairs can help the platform trace Safety Cases and Access Transparency records to a specific customer.